**A colleague ran a Claude smart report we don't want to keep. Can only the person who created it remove it?**

No. On Claude Enterprise, Admins can delete any smart report, so an Admin doesn't need to be the creator to remove one. This matters because several kinds of people can set up these reports on how a team uses Claude: Primary Owners, Owners, Admins, and anyone with a custom role that has analytics view access. If the unwanted report came from a colleague with such a custom role, for example, an Admin can still delete it.